A manager at a mid-sized online retailer keeps seeing orders that look wrong. The customers give a phone number, an email address and connect from some internet address, but nobody on her team can tell from those details alone whether the person behind them is genuine. She wants to know what kind of service works with exactly that information.

Trustfull is a fraud intelligence platform built around those three identifiers. It helps organizations detect and investigate fraud using signals drawn from phone numbers, email addresses and IP addresses, the numeric addresses that devices use on the internet. Detection covers spotting suspicious activity, and investigation covers looking deeper into a case once it has been flagged. Trustfull appears on the Claude marketplace with a connector that brings its fraud intelligence and risk assessments into Claude, which she can set up through the listing's "Add to Claude" button.